Projects that keep a list of their dependencies' licenses had an entry to update on adopting an October 21, 2026 release of a Claude client, such as Ruby SDK 2.0.0, Java SDK 3.0.0 or `ant` CLI 2.0.0. An entry reading "MIT License" did not match these versions, since Anthropic published the new SDK and CLI releases under Apache 2.0 instead. They also carried breaking changes that are independent of the API version.